To show where a week's Claude Code spending went, a report can give four lines: total input tokens and what they cost in dollars, total output tokens and what they cost, the total cost, and the cost per issue. A Mermaid pie chart titled "Token Usage Distribution" sits above those lines. This breakdown, populated with sample figures and not real spending, is the Cost Analysis part of the sample Claude Code Productivity Report in Anthropic's `claude-code-monitoring-guide` GitHub repository.